**`AWS default-chain credential resolve timed out`**

`AWS default-chain credential resolve timed out` is the detail Claude Code shows when the AWS default credential provider chain produces no credentials within 60 seconds, the default limit. Claude Code stops the resolve and fails the request. Because the failure is in local credential resolution, the request never reached Amazon Bedrock, Claude Platform on AWS, or the Mantle endpoint. From v2.1.267 the full message is:

```text
API Error: Could not load AWS credentials · AWS default-chain credential resolve timed out. Check or refresh your AWS credentials and try again.
```